**Adjusting how much a Managed Agents session may spend**

Giving a Claude Managed Agents session more room, or tightening its limit, is a repeatable change under the `managed-agents-2026-04-01` beta. Only clearing the limit with `budget=None` is irreversible. Each new limit has to exceed what the session already spent at list prices. A session that has consumed $0.12, for example, refuses a one-cent cap, as in the Python code below. The field being changed is `budget.max_list_cost`, sent through `sessions.update` with the amount in cents.

```python
try:
    client.beta.sessions.update(
        session.id,
        budget={"type": "limit", "max_list_cost": {"currency": "USD", "amount": "1"}},
        betas=["managed-agents-2026-04-01"],
    )
except anthropic.BadRequestError as e:
    print("lower rejected:", e.message)
```